Marcus teaches an evening programming class and wants a starter file for students who will connect Claude to a tool server in Ruby. He needs to know which libraries go at the top and what the class should hold before any connection exists.

The Ruby Model Context Protocol (MCP) client tutorial gives that skeleton. Its `client.rb` opens with four requires and defines an `MCPClient` class whose `initialize` sets three instance variables to `nil`:

```ruby
require "anthropic"
require "dotenv/load"
require "json"
require "mcp"

class MCPClient
  def initialize
    @mcp_client = nil
    @transport = nil
    @anthropic_client = nil
  end

  # methods will go here
end
```

The gems behind these lines are added with `bundle add anthropic dotenv mcp`. Students fill in `@transport` and `@mcp_client` later, in the method that connects to an MCP server.